The edge case of a breakout in Anthropic's agent-sdk-workshop repository has to be encoded in the breakout's mock data. A breakout is an agent scenario for attendees, and its edge case is the judgment test in which the obvious move is wrong. Take "account looks healthy but sponsor left" as the test: the departure of the sponsor needs to be findable in the interaction history among the JSON files in `data/`.